**How to update token budgets when moving from Claude Haiku 4.5 to Claude Haiku 5.5**

Token numbers collected on Claude Haiku 4.5 understate what the same text costs in tokens on Claude Haiku 5.5, whose newer tokenizer turns identical input into roughly 30 percent more tokens. These steps bring a Claude API application's budgets up to date.

1. **List every value expressed in tokens.** Include recorded prompt sizes, `max_tokens` settings and cost estimates. Whatever is measured or budgeted in tokens is affected by the change.

2. **Recount the prompts for Claude Haiku 5.5.** Count the real text again instead of scaling old numbers. The 30 percent figure is approximate and the true growth varies with content, so a routing prompt and an extraction prompt may not grow by the same amount.

3. **Revisit `max_tokens`.** This request parameter limits a response's output tokens. Existing values remain valid on Claude Haiku 5.5, but they were chosen under the older counts. Thinking tokens also count toward the limit, and adaptive thinking, in which the model decides when and how much to think, is on by default in Claude Haiku 5.5. A small limit can stop a response after a `thinking` block and before any text.

4. **Redo the cost estimates.** Base them on the recounted prompts, since unchanged text now amounts to more tokens.

5. **Leave request and response shapes alone for this change.** The tokenizer has no bearing on how requests and responses are structured. Other differences in Claude Haiku 5.5, such as assistant message prefill returning an error, do require code edits, but they are separate from tokenization.